The Data template is a Claude artifact template that builds dashboards, data stories, narrated short videos, and letters from your data platforms or connected apps, like Salesforce. Claude writes the queries, and each chart shows both its query and the time it was last refreshed. The template is available on Pro, Max, Ultra, Team, and Enterprise plans, and not on Free. On Enterprise plans it turns on by default on November 20, 2026, unless an owner has already saved a setting.